Two numbers disagree in a weekly report at a wine importer. The team remembers submitting dozens of bulk Claude jobs for tasting-note rewrites, yet the Python script counts only a fraction of them. The script calls a listing method and then reads `.data` from what comes back.

That attribute is the cause. In the Anthropic Python SDK, `.data` holds a single page of items. The return value of any `list()` call is itself iterable, and looping over it auto-paginates, meaning the SDK moves through every page on its own. Code that needs the complete set should loop over the result directly. For the importer's jobs, which are Message Batches, the count becomes:

```python
total = 0
for batch in client.messages.batches.list(limit=20):
    total += 1
```

The same rule applies to every `list()` method in the Python SDK.